# Worked example: one MCP client, four server URLs

A Model Context Protocol (MCP) client implements Streamable HTTP revision 2026-07-28. It also supports a legacy version that needs the `initialize` handshake, and the deprecated HTTP+SSE transport from 2024-11-05. The user supplies a URL that could belong to either transport, so the client starts each time by POSTing a modern request (one with per-request metadata) whose `Accept` header lists `application/json` and `text/event-stream`. Clients that span both eras MAY probe like this.

**Server A: the POST succeeds.** The client can assume Streamable HTTP.

**Server B: `400 Bad Request` with `UnsupportedProtocolVersionError`.** The client SHOULD examine the body of a `400` before any fallback, because modern servers use that status for this error, for `MissingRequiredClientCapabilityError` and for failed header validation. The error is a recognized modern one, so the server is modern. The client retries with a version from the advertised `supported` list. Had the error described a fault in the request, the client would have corrected the request.

**Server C: `400` with an empty body.** Nothing identifies a modern server. An empty or unrecognized body is the condition for falling back to `initialize`, after which the client stays on the legacy version for subsequent requests.

**Server D: `405 Method Not Allowed` with no recognized modern JSON-RPC error.** Modern servers return such an error for unsupported versions, unknown methods and header-validation failures, so the client tests for HTTP+SSE. It sends a GET to the URL, expecting a Server-Sent Events (SSE) stream with `endpoint` as the first event. The event arrives, and the client uses HTTP+SSE for all further communication. A `400` or `404 Not Found` without a recognized modern error also qualifies for this GET.